**Review notes on an agent's end-of-run message**

The draft below came from an agent finishing a `/claude-api latency-optimize` session, the claude-api skill's workflow for shortening time per completed task. The user had said that both speed and spend mattered.

```
Report table columns: change, seconds

Call 1 to AskUserQuestion: Which result should I apply?
  - Change A
  - Change B
  - Other
Call 2 to AskUserQuestion: What cost limit for further runs?
  - Same limit as before
  - Double the limit
  - Other
```

**Missing column.** The user cares about money as well as time, which is the case where `latency-optimize` and its spend-focused sibling `cost-optimize` work together. Each table must then show cost next to time, and this one shows only seconds. The table belongs in a report file, with a short summary in the chat.

**Right tool, too many calls.** `AskUserQuestion` puts decisions to the user as questions with concrete options, and both of these decisions suit it better than free-text prose. One call can hold several decisions, so the two calls should be merged.

**Redundant options.** Both questions end with a hand-written "Other". The tool appends a free-text option automatically, so these lines should be deleted. Each question still has two concrete options, inside the range of two to four.

**No recommendation.** The agent's preferred option goes first and carries the label "(Recommended)". The findings should also be written in the reply before the call is made, so the user has them while choosing.

**No fallback.** The tool may be absent, for example in headless runs. The agent should then ask one short question at a time, and if the user said not to wait, it states its assumption and continues.